# Worked example: researching a company outside your Common Room workspace

A rep asks Claude, "Tell me about acme.io," with the Common Room plugin from Anthropic's knowledge-work-plugins repository installed. The plugin's account-research skill first searches the whole workspace for an Organization with that domain. Suppose nothing matches.

**Turning to Prospector.** The skill does not let the lookup end there. It directs Claude to Common Room's Prospector, which, according to the skill, holds only companies that aren't in the user's workspace. Claude queries `ProspectorCompany` with `groupWebsite` `eq` acme.io and requests six fields: `description`, `employees`, `revenueRange`, `subIndustry`, `technologies` and `location`. The operator has to be `eq`, an exact match, because `like` returns unrelated companies. This read has no side effect: it adds nothing to the rep's workspace.

**Writing the answer.** The skill has a briefing template for accounts, and with missing data Claude is told not to fill it in. The reply shows only what was returned and states "Not in your workspace." Prospector fields go under their own label, and any web findings go under theirs.

**Offering to save.** Because the company isn't in Common Room, Claude asks the skill's set question, with the company's name filled in: "Want me to save [Company] to Common Room?" Nothing is created unless the rep agrees. If the rep says yes, Claude creates the organization with `commonroom_create_object`. Prospector found the company in this example, so the call passes `prospectorCompanyId`. Had Prospector come up empty, Claude would pass the domain, acme.io, instead.